A business owner asks "what is going on with Marcus," not "show me all the missed punches," so payroll flags are arranged under each employee's name. Employees with unknown hours come at the top, followed by those with large dollar variances and then the rest. One bundled confirmation would invite skimming and defeat the purpose, which is why every flag gets its own question and a recorded answer. These presentation instructions are given to Claude by payroll-prep, a skill in Anthropic's Small Business plugin.